The support-desk example plan in Anthropic's single-agent-loop-kit repository, from an audit dated 2026-10-08, included two open questions for owners about moving rules out of prompts and into tools. For the account work it asked: "OK to mask the address in `get_account` output rather than rely on the prompt?" For returns it asked who signs off on moving the eligibility check into `create_return`. Both were posed as questions for owners to answer.